**Our UI has the answer on the left and a "what the document says" panel on the right. Which Claude API fields feed each side?**

Fill the left side from each block's `text` and the right side from `cited_text`. In a Messages API response with citations enabled, `text` holds Claude's own phrasing of a claim, and every entry in the block's `citations` list has a `cited_text` value holding the exact passage from the document:

```json
{
  "type": "text",
  "text": "the sky is blue",
  "citations": [
    {
      "type": "char_location",
      "cited_text": "The sky is blue.",
      "document_index": 0,
      "document_title": "Example Document",
      "start_char_index": 20,
      "end_char_index": 36
    }
  ]
}
```

The two strings can differ, as the capital letter and the period show here. The passage in `cited_text` does not count toward output tokens.